# Briefing for SIU reviewers: reading fraud-detection output

**Subject.** The fraud-detection skill in Anthropic's anthropics/healthcare repository screens a Medicare/Medicaid claims corpus and prepares ranked, cited referrals for a payer's SIU or program-integrity team. Its outputs describe "indicators consistent with [scheme]" and are not a determination of fraud.

**Files you receive.** Each run has its own directory, `$FRAUD_OUT_DIR`. The renderers place three kinds of file there: `index.html`, the dashboard; `provider-packet-<npi>.html`, one packet for each provider, named by NPI; and `referrals.xlsx`, the spreadsheet.

**What Claude reports in the conversation.** The skill instructs Claude to pass along the ranked referrals with their NPI, schemes, exposure $ and confidence, together with total exposure. These come from the workflow result and are repeated verbatim wherever numbers are cited. When `meta.disclaimer` is set, Claude is to surface it. The instruction is explicit that Claude must "not add any dollar or rule the deterministic floor did not produce", the floor being the detection code that runs without model calls.

**How the figures are checked.** A script, `scripts/gate.js`, acts as a citation gate. It independently recomputes every number a finding cites. Findings without a citation, and findings whose values fail to reproduce, are removed under a rule called "citation-or-zero". The skill states it this way: "Every allegation cites a public rule with a value the gate independently recomputes, or it is dropped."

**Where the model's role ends.** The model is free to adjudicate, explore and narrate. Under what the skill calls its inviolable line, though, every dollar amount and every rule allegation has to trace back to a deterministic recompute made at the detect stage by that gate.